Most requests in a university timetabling tool finish without trouble, but the full-semester job on Claude Fable 5.1 keeps dropping its connection. The developer has wrapped the call in retries, and the same job fails again after another long wait.

Response times grow when Claude thinks, and Claude Fable 5.1 uses adaptive thinking by default. On the Claude API, a request with more than about 32,000 tokens of thinking can hit timeouts and connection limits. Batch processing is the recommended route for a request of that size, so the semester job belongs in a batch.

Small queries, such as checking one room conflict, can remain ordinary requests. Their loading states should still allow for slower answers whenever Claude thinks. The 32,000 figure is approximate and refers to thinking tokens.